**Reading organization spend limits in Go: one or many**

When browsing an organization's spend limits, the Anthropic Go SDK requests GET /v1/organizations/spend_limits and hands back a `*pagination.PageCursor[anthropic.BetaSpendLimit]`. The beta method for that is `client.Beta.Organization.SpendLimits.List`, which accepts `anthropic.BetaOrganizationSpendLimitListParams`. When the ID of a limit is already known, GET /v1/organizations/spend_limits/{spend_limit_id} yields a single `*anthropic.BetaSpendLimit`. That lookup needs only a context and the ID string, passed to the beta method `client.Beta.Organization.SpendLimits.Get`.

```go
var params anthropic.BetaOrganizationSpendLimitListParams
limits, err := client.Beta.Organization.SpendLimits.List(ctx, params)

limit, err := client.Beta.Organization.SpendLimits.Get(ctx, spendLimitID)
```